**Microsoft Foundry is operated by Anthropic, so I figured Claude Code there matches my Max plan. Does it?**

No. Foundry is Anthropic-operated, but the features Claude Code can reach depend on how you authenticate. When you set `CLAUDE_CODE_USE_FOUNDRY`, you lose the features that require a Claude subscription and a claude.ai sign-in, including cloud sessions, Remote Control, Artifacts, and computer use. Desktop is a partial exception, available only via Claude Desktop on 3P.

Beyond those, Claude Code on Microsoft Foundry has no fast mode, no Advisor (which is deprecated), no Channels, no analytics dashboard, and no server-managed settings. The `/design-sync` and `/import` commands are unavailable too.